For a batch that labels short texts as positive, negative or neutral, a developer can select the low effort level on each request. An example setup for the Message Batches API runs on Claude Haiku 5.5 (`claude-haiku-5-5`) with `max_tokens=1024` and asks for a one-word answer. The setting belongs among the request's message parameters, which the Anthropic Python SDK holds in `MessageCreateParamsNonStreaming`, and it is written `output_config={"effort": "low"}`.